Anyone looking for an `ant beta:organization` subcommand for customer-managed encryption keys (CMEK) will find none listed. CMEK work in the Claude Admin API goes through an SDK release from August 26, 2026 or later, or through REST. The supported actions on an external key are creating it and validating it. Python exposes them as `create` and `validate` on `client.beta.organization.external_keys`, and HTTP clients address `/v1/organizations/external_keys`.